**Q: Is there any undo for removing a session volume? The disk on our Compose host for self-hosted Claude Managed Agents is full, and the volume I want to drop has one report I'd like to keep.**

There's no undo: `docker volume rm <volume-name>` permanently deletes the volume's files. Save the report before you run it. Going through a container won't work, since that kind of copy fails while the disk is full. On Linux, after stopping the session's container, archive the volume's contents straight from its mount point to a different disk:

```bash
(umask 077 && sudo tar \
  -C "$(docker volume inspect -f '{{.Mountpoint}}' <volume-name>)" \
  -cf - . > <file-on-another-disk>)
```

Check the copy, and then free the space:

```bash
docker volume rm <volume-name>
```